**Glossary: terms that appear when planning an MCP tunnel on Claude Platform**

**MCP tunnel.** A connection from a Claude Platform workspace to private Model Context Protocol (MCP) servers. Each exposed server gets a hostname under the tunnel domain, such as `docs.<your-tunnel-domain>`.

**Research preview.** The maturity level of MCP tunnels on Claude Platform. It applies on every model, so moving a workload from `claude-sonnet-5-6` to `claude-opus-5-6`, or to any other model, leaves the status as it was. During the preview, tunnels come with no uptime, support or continuity commitment, and Anthropic may modify or discontinue them at any time.

**MCP connector.** The mechanism through which the Messages API uses tunneled servers. The server's URL goes in the `mcp_servers` array, as it would for any other remote MCP server, and only the `url` value is specific to the tunnel.

**Beta header.** A header that opens experimental features and new model capabilities to a Claude API request before they become part of the standard API. The value `mcp-client-2026-09-15` is one example. It is among the three that the Messages API accepts for MCP tunnels, alongside `mcp-client-2026-11-21` and `mcp-client-2025-11-20`.

**`/v1/tunnels`.** The endpoint to which the data-handling statuses of MCP tunnels apply. Its zero data retention status and its HIPAA status both read "Not eligible."

**Zero data retention (ZDR).** One of the two data-handling categories reported for MCP tunnels, HIPAA being the other. The feature qualifies for neither category.